**At what point do I save my position when backfilling Compliance API activities? After every request?**

The backfill loop for the Compliance API Activity Feed writes the cursor to storage once, after the loop exits and every page has been stored. A cursor is the opaque `last_id` string from a response, sent back unchanged as `after_id` to reach older entries. With no stored cursor, the first request leaves `after_id` out. Inside the loop, the in-memory cursor advances only when `last_id` is not null, and the loop ends when `has_more` is false.

```text
cursor = stored_cursor
loop:
  if cursor is not null:
    page = GET /v1/compliance/activities?after_id={cursor}&limit=100
  else:
    page = GET /v1/compliance/activities?limit=100
  store(page.data)
  if page.last_id is not null:
    cursor = page.last_id
  if not page.has_more: break
persist(cursor)
```